A fan-fiction continuity checker lets readers pay a small fee per manuscript. Four agents on different models share the work, and the developer planned to split a $5 allowance into four slices and track each one herself.

A session budget in Claude Managed Agents (beta, header `managed-agents-2026-04-01`) makes the slicing unnecessary. It is a single cap shared across all of a session's threads, where a session thread is the place in which one agent works. The amount is given in cents, so her $5 limit is "500"; entering "5" would mean five cents.

Each thread's cost is priced at that thread's own served model, so the four agents draw on the common cap at their own prices. As the cap is reached, threads pause independently, so her interface should expect each agent to pause on its own.